To avoid blocking people when a Claude Enterprise organization moves from Standard and Premium seats to usage-based seats, admins check three kinds of caps beforehand. Group spend limits remain and will count all usage, and any limit set for the usage-based seat type needs a look as well. Individual caps too small for a person's full usage should be increased; these appear in Organization settings → Usage under Spend limits by user.